**Rules and their exceptions: offering ZDR to end customers on Claude Platform**

Most rules about offering zero data retention (ZDR) to a platform's own customers ("end customers") come with a limit or an exception. Each pair below should be learned together.

**Rule:** Check which end customers are eligible before offering them ZDR, and keep ineligible ones on standard data retention.
**Limit:** The check covers certain models only, and the standard-retention requirement applies on those models.

**Rule:** Get Anthropic's eligibility list and check end customers against it.
**Exceptions:** A platform whose eligibility criteria Anthropic has approved in writing applies those criteria to each end customer first, then checks the list for the ones who don't meet them. A platform that Anthropic told its end customers apply directly follows "Let end customers apply for zero data retention" instead.

**Rule:** Finish the eligibility steps before an end customer is offered ZDR on a covered model.
**Exception:** When Anthropic has given a later date for a specific model, that date is the deadline for that model. The Platform Zero Data Retention terms might still need to be accepted ahead of it.

**Rule:** A platform that offers ZDR from several organizations accepts those terms in each one.
**Exception:** Linked organizations don't need separate acceptance. Accepting in one linked organization can turn on ZDR in the others too, which is why traffic has to be separated in every organization before anyone accepts.

**Rule:** For an organization on the Claude API, the admin signs in to the Verification Portal at https://portal.anthropic.com/programs/platform-terms and selects the organization.
**Exception:** A platform that uses Amazon Bedrock starts in AWS.